Assessments, inventory and risk form one area of privacy operations that a Claude marketplace plugin covers with its tools. Three names refer to assessments: `search_assessments`, `search_assessment_templates` and `get_assessment_context`. The same group holds `search_inventory`, `search_processing_activities`, `search_risks` and `add_system`. Separately, product feedback has its own tool, `submit_product_feedback`. The plugin offering all of these is DataGrail, which lists 24 tools in total.